**How would I ask a Claude Managed Agents workflow run for a deadline and for partial results when something fails?**

Say both in plain language in the agent's system prompt. A workflow run is the background execution of a program that the agent writes to coordinate many agents, and your wording guides how it handles trouble. For failures:

```text
One agent failing must not fail the run. If an agent fails to read a contract, list that contract as not covered. When the run ends, tell me which contracts weren't covered.
```

For the deadline:

```text
Give the run a one-hour time limit.
```

The first instruction asks for findings on what was read plus a list of gaps at the end. Managed Agents is in beta, and dynamic workflows require `multiagent.type` set to `"multiagent_20261001"`, which isn't available on Amazon Bedrock.